**Are Compliance and Plugins reads treated the same on an audit key that spans linked organizations?** *Writing a collector that loops over every Claude Enterprise organization under our parent, and I want to know what to expect from each.*

The two APIs differ. Assuming your Enterprise Admin API key holds `read:org_audit` and does reach all linked organizations, it can read the Compliance API of every one of them. Plugins API reads are narrower: they extend only to those linked organizations that have access to the Plugins API. Build the loop so that it doesn't expect plugin data from an organization without that access. Confirm the key's reach before you start, because a newly created key with `read:org_audit` covers only the organization it was created in.